Every time Kenji's game-asset agent uses any tool, his checking function runs, although he only cares about moments when files get created or changed. He has been opening the function with a stack of `if` statements to skip everything else.

His function is a hook in the Claude Agent SDK, a callback that runs on an agent event, and hooks accept an optional matcher that does this filtering. A matcher is a pattern that the SDK tests against the event's target, such as the tool name. The pattern `"Write|Edit"` narrows a hook to Write and Edit tool calls. In TypeScript, this goes in the `options` passed to `query()`, with `checkAsset` as his callback:

```typescript
hooks: {
  PreToolUse: [{ matcher: "Write|Edit", hooks: [checkAsset] }]
}
```

One consequence matters for Kenji: if Claude writes a file with a Bash command, this hook doesn't run.